**Q: We didn't circulate any slides or pre-reads for our last committee meeting. I assume the board-minutes skill in claude-for-legal will just write a plausible discussion based on the agenda topics?**

No. The board-minutes skill in Anthropic's corporate-legal plugin prohibits that directly: "Do not fabricate discussion content." When there are no meeting materials, it tells Claude to ask you for the agenda items verbally and continue drafting with placeholders where the discussion would go. Each gap gets this marker:

```
[PLACEHOLDER — summarize discussion here]
```

Claude is also told to flag the placeholder clearly. The agenda items you describe give the draft its structure, while the account of what the board discussed remains open until someone supplies it.